**How to manage storage and cloud recordings with the Zoom Video SDK API**

These steps follow the Video SDK API reference in the partner-built Zoom plugin (anthropics/knowledge-work-plugins). Values in braces are placeholders for real identifiers.

1. **Confirm scopes first.** The reference warns that scope names are defined per operation and are frequently granular. Look up each operation's page on Zoom API Hub for the exact scopes before writing code.

2. **Configure Bring Your Own Storage (BYOS).** Update the settings with `PATCH /videosdk/settings/storage`. Add a storage location with `POST /videosdk/settings/storage/location`, and send GET to the same path to list locations. To read, change or remove one location, use GET, PATCH or DELETE on `/videosdk/settings/storage/location/{storageLocationId}`.

3. **Find recordings.** For a whole account, call `GET /videosdk/recordings`. For one session, call `GET /videosdk/sessions/{sessionId}/recordings`.

4. **Delete at the right level.** The two delete calls differ in reach:

```
DELETE /videosdk/sessions/{sessionId}/recordings
DELETE /videosdk/sessions/{sessionId}/recordings/{recordingId}
```

The first (`recordingDelete`) removes the session's recordings. The second (`recordingDeleteOne`) removes a single recording file.

5. **Recover recordings.** Recovery uses PUT on a path ending in `status`, again at two levels:

```
PUT /videosdk/sessions/{sessionId}/recordings/status
PUT /videosdk/sessions/{sessionId}/recordings/{recordingId}/status
```

Use the first (`recordingStatusUpdate`) to recover a session's recordings and the second (`recordingStatusUpdateOne`) to recover one recording. Each recovery path is the matching delete path with `/status` appended.